Three items go into the conversation when Python code attaches an instruction to a tool result: Claude's message, the tool response, and the new user message, in that order. All three are needed because the beta tool runner of the Claude SDK skips its own append once you manage history. Create the runner with `client.beta.messages.tool_runner(...)` and `max_iterations=10`, act only on `"tool_use"` turns, and leave other turns untouched so the loop can exit. The three items are passed to `runner.append_messages()`:

```python
for message in runner:
    if message.stop_reason != "tool_use":
        continue

    tool_response = runner.generate_tool_call_response()
    if tool_response is not None:
        runner.append_messages(
            message,
            tool_response,
            {"role": "user", "content": "Answer in one sentence."},
        )
```